**Q: Our team lives in Slack. What can Claude actually do with our GitHub repos from there?**

Claude Tag, which you use by mentioning `@Claude` in Slack, does three main kinds of GitHub work. It reads the code to answer questions in the thread where you ask them. It watches pull requests that you name and reports when they change. It also makes changes you describe and hands them back as draft pull requests. There is one limit to plan around: Claude works only with the repositories that an admin granted for that particular Slack channel. A repository your company owns but never granted to the channel is out of reach there.